`claude update` is the command that upgrades Claude Code. It matters for anyone using Claude Code with Claude in Amazon Bedrock, the offering that serves Claude through the Messages API on the `bedrock-mantle` endpoint. For that pairing, Anthropic's guidance is to be on the latest version of Claude Code.

```bash
claude update
```